**AnthropicBedrockMantle and Bedrock support in the Go SDK**

`AnthropicBedrockMantle` is a client for Bedrock that the Anthropic Go SDK (`anthropic-sdk-go`) added in version 1.32.0, released 2026-04-07. It came about five months after another Bedrock change in the same SDK: version 1.17.0, dated 2025-11-05, altered the Bedrock integration so that beta headers were re-routed through the request body.